Fine-grained Tool Streaming changes when a Claude API client receives a tool's input: the input arrives while it is still being written. That timing carries a responsibility. The JSON that the client holds may be partial or invalid, and the client's code has to be prepared to handle both cases. The feature also has its own availability, which a developer should check.